A year-over-year move of more than roughly 20% in any region or segment is the threshold at which an agent in Anthropic's Research Desk workshop should flag the change in its report. It should also flag customer-concentration disclosures, typically worded "one customer accounted for X% of revenue", and show the segment and geographic numbers next to consolidated revenue. These instructions belong to the `edgartools-sec-data` skill for reading SEC filings, in the anthropics/cwc-workshops repository.